**Reviewing the refresh sample's constants. Can I raise `SECOND_REQUEST_DEADLINE_SECONDS`?**

Keep it under the 10-second read timeout. Anthropic's Python sample for Claude Platform OAuth Linked billing (beta) sets:

```python
REQUEST_TIMEOUT = httpx2.Timeout(10, connect=2)
SECOND_REQUEST_DEADLINE_SECONDS = 4  # keep this under the 10-second read timeout
```

It waits up to 2 seconds to reach `auth.claude.com` and 10 seconds for an answer, and sends a second request only within 4 seconds of the first. That gives the resend time to arrive within 30 seconds of the refresh token being replaced, after which a resend ends the connection. It also means a request that timed out is never sent again. When only the write to your secret store fails, the sample retries the write and doesn't refresh again.